**Decision guide: a Claude Duet password prompt, and where to report problems**

Anthropic says that an agent which signs in for its user, as Claude Duet does, changes phishing in two ways. Claude Duet's sign-in form is designed to keep the password from the model, so a hidden instruction has a harder time extracting it. The form is also a target in its own right, since anything that asks for a password can be imitated.

**Where did the prompt appear?** The genuine form appears only inside the Claude app. It never comes as a link, a text message, an email, or a website other than claude.ai. A request for your password that looks like Claude Duet but appears anywhere else is not legitimate.

**Did you ask for this sign-in?** The form appears only during a sign-in that you requested.

**Have you found a security vulnerability?** Report it through Anthropic's public bug bounty program on HackerOne. Claude Duet is in scope. The program rewards valid reports and offers safe harbor for good-faith research under Anthropic's responsible disclosure policy.

**Did something go wrong, or do you want a different protection or control?** Tell Claude Duet in plain words, and it will file a report for Anthropic's team.

**Could the sign-in process differ later?** Yes. In its safety post, published October 23, 2026 and updated December 10, 2026, Anthropic listed how users sign in among the parts of Claude Duet still changing, along with how often it asks for approval and how well the sensitive-information checks tell what's private from what's harmless.